**Five wrong assumptions about the Spend Limits API**

Developers who automate spend limits for a Claude Enterprise organization, the only kind that has this API, can start from guesses that do not hold. All calls below use an Enterprise Admin API key.

**"The member's request tells me how much to grant."** A spend limit increase request, created when a member clicks **Request more usage** in claude.ai, carries no requested amount. The admin picks the new limit and sends it as `amount` to `POST /v1/organizations/spend_limit_increase_requests/{id}/approve`.

**"I can script the seat-tier default."** The only scope type that `POST /v1/organizations/spend_limits` takes is `"user"`. Seat-tier, group, and organization-level defaults are configured in claude.ai settings, and `DELETE /v1/organizations/spend_limits/{spend_limit_id}` cannot delete those rows either.

**"An old override has to be deleted before I set a new one."** The `POST` is an upsert on `(scope, period)`. With the `write:spend_limits` scope, sending a new amount for the same user and period overwrites the existing per-user limit in place.

**"Denying twice is an error."** A second call to `POST /v1/organizations/spend_limit_increase_requests/{id}/deny` (also `write:spend_limits`) on a `denied` request returns HTTP 200 with the existing resource, so retries are safe. The rejected case is a denial of an `approved` request, which signals a conflicting decision.

**"The request list is a complete history."** `GET /v1/organizations/spend_limit_increase_requests` leaves out requests from people who have left the organization. It returns the rest newest first, and it filters by `status[]` (`pending`, `approved`, `denied`) and by requester through `actor_ids[]`.